**Q: Can you show me what a vault declaration looks like with the Anthropic Terraform provider? And do I have to use "production" and "Example vault" the way the docs do?**

Here is the example from the provider's documentation for `anthropic_beta_vault`, the resource for a vault that stores credentials for agents during sessions:

```terraform
resource "anthropic_beta_vault" "example_beta_vault" {
  display_name = "Example vault"
  metadata     = { environment = "production" }
}
```

Those values are samples, so you don't have to keep them. The label `example_beta_vault`, the name `"Example vault"` and the pair `environment = "production"` can all be replaced with your own. The resource type `anthropic_beta_vault` stays as written. `display_name` is required and takes 1-255 characters, while `metadata` is optional and is written as a map of string keys to string values.